In the Anthropic Go SDK, `retry-after` governs timing: when a Claude API response includes this header and the request is going to be retried, the SDK waits for as long as the header specifies before the next attempt. If the header gives no such wait, the pause comes from a short exponential backoff instead. By default a request is retried up to two times.